**Troubleshooting: Claude Code cost figures don't match your `modelPricing` rates**

These symptoms concern `modelPricing`, the managed setting (Claude Code v2.1.242 or later) whose `multiplier` and `overrides` fields replace list prices in places such as `/usage` and the status line.

*A model with no row of its own shows a lower cost than list price.* Look at `multiplier`. It scales every cost Claude Code computes, whether an `overrides` row covers the model or not. Values under 1 discount and values over 1 mark up. The number must be greater than 0 and no more than 10, and versions before v2.1.271 ignore a markup with a warning.

*A model with a row shows less than the rate you wrote.* A `multiplier` below 1 is applied on top of the row's rates. With `"multiplier": 0.85`, an `output` rate of 12 is reported as 10.2.

*Fast mode or US-only inference adds nothing to the figure.* This is by design. Claude Code uses a row's rates exactly as written and doesn't add the fast-mode surcharge or the US-only-inference rate to them.

*One row has no effect while the others work.* Claude Code discards a row containing a rate it can't parse and keeps the rest of the setting. It treats an unparsable `multiplier` the same way, dropping only that field.

*A gateway alias row prices only part of the traffic.* A key that isn't a built-in model's ID applies to that one ID alone.

*An ID ignores the row keyed by its built-in model ID.* Check whether another key matches the ID exactly. When both kinds of row fit, the exact match wins.